Consider a software company that gets Claude from a platform on Amazon Bedrock, uses it internally, and also serves it to its own customers. Enterprise Frontier Safeguards (EFS) covers the internal use and not the traffic served onward. A platform onboarding this kind of end customer should check for the situation before creating anything, and handle it by using two user profiles instead of one.